**`end_turn` in a Claude response on Amazon Bedrock: error or normal?**

Normal. The stop reason is the field on every Claude response from Amazon Bedrock that explains why generation ended, and Python code reads it as `response["stopReason"]`. The value `"end_turn"` means that the model finished generating its response.

It differs from the other common values. With `"tool_use"` Claude wants a tool called, with `"max_tokens"` the output limit was hit, and with `"stop_sequence"` Claude met a stop sequence that you supplied. In a tool use loop that continues only on `"tool_use"`, an `"end_turn"` response ends the loop: your code keeps Claude's reply in the message history and has no tools to run for that turn.